The Tavily connector, listed in the Claude marketplace as a way to give Claude real-time web access, provides five tools. Each tool name begins with the prefix `tavily_`, and the marketplace page lists them in this order:

```
tavily_search
tavily_extract
tavily_crawl
tavily_map
tavily_research
```

These five names make up the listing's full set of tools.